**Why the session store adapters are copied into a project**

Keeping heavyweight optional dependencies out of the Claude Agent SDK package for TypeScript is the reason its S3, Redis and Postgres transcript backends live under `examples/`. The consequence is a three-step setup: bring the directory you need into your own codebase, install that backend's client library, and hand an instance to `query()` in the `sessionStore` option. The class you are after is in `src/{Backend}SessionStore.ts`. These reference `SessionStore` adapters are not maintained as production code.

```typescript
import { S3Client } from '@aws-sdk/client-s3'
import { query } from '@anthropic-ai/claude-agent-sdk'
import { S3SessionStore } from './S3SessionStore.js'

const store = new S3SessionStore({
  bucket: 'my-claude-sessions',
  prefix: 'transcripts',
  client: new S3Client({ region: 'us-east-1' }),
})

for await (const message of query({
  prompt: 'Hello!',
  options: { sessionStore: store },
})) {
  if (message.type === 'result' && message.subtype === 'success') {
    console.log(message.result)
  }
}
```